The effort level for Claude Fable 5.2 takes one of five values: `low`, `medium`, `high`, `xhigh`, or `max`. That one choice governs four things, namely the amount of thinking the model does, the number of tool calls it makes, the time a turn takes, and the number of tokens it consumes. Treat effort as something to tune together with the prompt, adjusting both while developing an application on Claude Fable 5.2.